A curated list of AI agent skills for legal work and a curated collection of agent skills for legal work both appear among the registries that the Legal Builder Hub plugin watches by default, in Anthropic's claude-for-legal repository. The list is awesome-legal-skills (`github.com/lawvable/awesome-legal-skills`), and the collection is agent-skills (`github.com/lawvable/agent-skills`). Both of these GitHub registries come from the same source, Lawvable.